**I review a lot of SQL, and subqueries and joins are where I see the most trouble. What guidance does the Data Analyst plugin's `/write-query` skill give on those?**

The `/write-query` skill in Anthropic's Data Analyst plugin lists four performance rules on this. For subqueries with large result sets, Claude is told to prefer `EXISTS` over `IN`. The JOIN type should be the appropriate one, and the skill's specific warning is not to use LEFT JOIN when INNER JOIN is correct. Correlated subqueries, which refer back to the outer query, should be avoided when a JOIN or a window function works. The last rule is to be mindful of exploding joins, meaning many-to-many joins.